**Observe, then adjust: the closing steps of a Claude Fable 5.2 migration**

The last two migration steps for Claude Fable 5.2 are observation and adjustment. Observation means running the longest agentic tasks and noting where the model stops early, asks for approvals it doesn't need, goes quiet, delegates more than the task needs, or adds to existing code that was supposed to be restructured. Adjustment means applying the prompt text or advice for each behavior actually seen. Changes go in one at a time, with effect and token cost measured on the team's own tasks.